The baseline-only form of `report.html` is what the claude-api skill's report builders render when a single baseline variant is on disk. In this state the report is a pure eval viewer. With the full viewer, it consists of a per-case table plus click-through transcripts. With the lite report, the per-case table offers links to trace files in place of those click-through transcripts.